**Lab exercise: what survives in a Claude bash tool session**

*Goal.* Predict the state of the shell after each call to the bash tool (`bash_20250124`), the Claude API tool through which Claude requests shell commands that your application runs.

*Setup.* Your application starts one bash process and keeps it alive between tool calls. It has to, because the Claude API is stateless and requests carry nothing about the shell. When the session begins, how long it lasts and when it restarts are all under the application's control.

*Inputs.* Suppose these arrive in consecutive `tool_use` blocks:

```text
1. {"command": "mkdir -p work && cd work && export STAGE=draft && echo hi > note.txt"}
2. {"command": "pwd && echo $STAGE && cat note.txt"}
3. {"restart": true}
4. {"command": "pwd && echo $STAGE"}
```

*Question A: what does call 2 print?* It shows a path ending in `work`, then `draft`, then `hi`. Both commands ran in the same live process, so the working directory, the environment variable and the new file were still there.

*Question B: is call 3 valid without `command`?* It is. `command` is required unless `restart` is being used, and `restart` itself is optional. A handler has to accept a command input and a restart input alike.

*Question C: what does the application do for call 3?* It kills the shell process, launches a replacement, and sends a `tool_result` block confirming that the restart happened.

*Question D: what does call 4 find?* A clean session. The change of directory and the `STAGE` variable are gone, and so is any process that had been running in the old session.